# Reviewer's briefing: reading a variance-commentary table

**What produced it.** The table comes from variance-commentary, a skill of the month-end-closer agent plugin in Anthropic's anthropics/financial-services repository on GitHub. The skill is meant for the month-end close package and for management reporting. It writes flux commentary (explanations of movements in account lines) for every P&L and balance-sheet line over threshold, measuring the current period against both the prior period and budget.

**Which threshold applied.** Claude is told to use whatever materiality threshold the firm provides. The skill's default is the greater of two amounts: 5% of the line or a fixed floor. Under the default, then, the floor sets the threshold whenever 5% of a line comes to less than the floor.

**Why some small movements appear.** Revenue, headcount cost and cash may show up with variances under the threshold. That is intended, because those three lines form the "always comment" list and are flagged regardless of the size of their variance.

**What each row should contain.** A flagged line shows its account or caption under Line, followed by its Current, Prior and Budget values. Δ vs prior and Δ vs budget come next, each given as both an amount and a percentage. The last column is Driver.

**What a Driver should say.** It is one sentence, and it explains the movement from underlying activity without merely restating the number. The skill illustrates the standard with a pair: "Cloud spend increased $1.2M (18%)." is the version to avoid, while "Cloud spend up $1.2M on incremental GPU reservations for the May launch" is the version it wants, because that sentence gives the reason.